A consultant on the Max plan wants to check how much she has spent beyond her plan this month. Her client, who has billing access on a Team plan, wants the equivalent page for his company. Both have been hunting through menus.

Typing `/usage-credits` in Claude Code, while signed in with a claude.ai subscription, takes each to the right place. For a Pro, Max, or Ultra subscriber it opens **Settings > Usage** on claude.ai in the browser. The **Usage credits** section there lets her switch usage credits, which allow work past the plan's usage limit, on or off, and shows the credit balance, this month's spend, and the monthly spend limit. For a Team or Enterprise member with billing access, the command opens **Organization settings > Usage** in the browser instead.